**Q: I'm only tidying attribute descriptions in terraform-provider-anthropic. That can't affect the tfcompat check, can it?**

It can. `tfcompat`, the repository's breaking-change tool, draws test values from attribute descriptions, including quoted literals, numbers, `Available values`, and file paths. It builds its configurations from OLD, the base checkout it compares against. If you remove such a value from a description, the tool may be unable to test that path in the next pull request, and the path becomes a finding of kind `uncovered`. The tfcompat README's advice is to run the changed checkout against itself to check, passing it as both OLD and NEW.